**Claude's diagram came out cramped. Fix?**

*Everything is squeezed together in the visual Claude put in its answer. Should I rewrite my whole prompt?*

Try a shorter step first: reply in the same conversation and ask Claude to clean up the formatting. When an inline visual, the diagram, chart or interactive piece that Claude builds within a chat answer, comes back cramped, that request usually fixes it on the next turn. A message as brief as "This visual is cramped, please clean up the formatting" makes the request. The fix works usually, not always, so check the version that comes back.